After a platform takes away a customer's Enterprise Frontier Safeguards (EFS) eligibility mark, the customer's user profile shows no EFS entry, and that outcome is normal. The same emptiness without any mark removal needs follow-up under "A customer has no status". In both situations the code sees `None` in Python or Rust, `nil` in Ruby, `Optional.empty()` in Java, or otherwise `null`. The field in question is `programs.efs`, written `Programs.Efs` in C# and Go.